Inside a textile mill, the network was built to keep loom controllers isolated, and little traffic leaves it. A developer there is connecting the production-planning server to Claude and has diagnostic output on screen, with no idea which part to act on.

The output comes from `doctor`, the command that diagnoses the tunnel client of a Claude Enterprise MCP tunnel when it never connects. Each result maps to a fix.

When the DNS or TCP check fails, the developer compares the mill's firewall rules with the outbound connections that the tunnel stack makes.

When the output contains an error message, or the tunnel client's log holds one, that message is looked up among the tunnel client errors.

A TLS failure and a `local proxy` failure each have a separate fix. A run in which every check passes still leaves tunnel capacity and `exceeds limit 100` to check.